`--web isn't available yet` is a message from `claude mcp add --web`, the Claude Code command that adds a remote MCP server to claude.ai as a connector. First confirm support: v2.1.330 or later on Pro, Max, or Ultra, and v2.1.332 or later on Team or Enterprise. Then retry, since the check for your plan may not have finished. If the message persists, add the server to your Claude Code configuration with `--transport http`. On Team or Enterprise, you can instead connect the connector at claude.ai/customize/connectors, or ask an Owner to add it in Organization settings > Connectors.